A developer who never says how much more a task may cost still hears about the Claude API latency options that cost money. The `/claude-api latency-optimize` workflow lists such a lever, pre-warming for example, with its price and the label "above your cost limit" instead of dropping it. The limit being applied in that case is an assumed one, and the label says so. It holds total cost per task to today's level or lower and is named "no extra cost".